`parentSettingsBehavior` set to `"merge"` in Claude Code's managed settings reaches beyond Claude Desktop's SSH remote sessions. It applies to every application that starts Claude Code under those settings, Claude Desktop's local Code sessions included, and it lets that application's allow rules and sandbox allowlists apply. If the same settings set `sandbox.failIfUnavailable` to `true`, sessions whose policy asks for a sandbox then don't start on Windows, or on any machine where the sandbox can't start.